To see GitHub connector usage from either chat or Claude Code, a Claude Enterprise organization sends two `product` values, which are joined by OR, and one `connector_name` value, joined to them by AND. The Claude API's Get Connector Usage endpoint (API key scope `read:analytics`) also narrows by `rbac_group_id` and by `user_id`, a tagged `user_...` id from earlier responses; other dimensions get a 400. These `dimension:value` entries, 100 at most, go in `filter[]`.

```
GET /v1/organizations/analytics/connectors?date=2026-06-10&filter[]=product:chat&filter[]=product:claude_code&filter[]=connector_name:github
```